**Q: Our analysts already lean on Dremio for their BI work, and I'm curious how an AI agent compares. Does it get some lesser version, or the same consistency and speed they do?**

The Dremio Cloud listing in the Claude marketplace says the agent gets the same. AI agents that use Dremio's Model Context Protocol (MCP) server benefit, in the listing's words, from "the same semantic consistency and performance that teams rely on for analytics and BI," where BI means business intelligence. The listing also explains that agents reach lakehouse data through Dremio's unified semantic layer and respect shared business definitions, interacting with data exactly as users do in Dremio. It pairs this claim with another: agents see only what they are authorized to see.